**`claude_code.hook_execution_start`: covered hook events**

`claude_code.hook_execution_start` is the OpenTelemetry event that Claude Code logs when one or more hooks begin executing for any of these hook events:

* Tool calls: `PreToolUse`, `PostToolUse`, `PostToolUseFailure`, `PostToolBatch`, `PermissionRequest`, `PermissionDenied`
* Prompts and turns: `UserPromptSubmit`, `UserPromptExpansion`, `PreSkillShellCommand`, `Stop`
* Subagents and tasks: `SubagentStart`, `SubagentStop`, `TaskCreated`, `TaskCompleted`, `TeammateIdle`
* Sessions and models: `SessionStart`, `Setup`, `PreModelSwitch`, `PostModelSwitch`